**Opening your GitHub repository from inside Claude Code**

Suppose you want the repository's web page one click away while you work in Claude Code. A custom status line can provide that. This bar, drawn at the bottom of Claude Code from the output of your own script, is able to show link text that opens in a browser. Mac users Cmd-click the text, while Windows and Linux users Ctrl-click it. A link to the GitHub repository of the current project is one example of what the script can print.